**Account history that hides a member's saved instructions**

Suppose a member began moving personal account data into an organization before September 1, 2026 (UTC). Whether the move finished, and whether a domain claim prompted it, makes no difference: neither the claude.ai nor the Cowork instructions are returned. The same happens after starting fresh in a domain claim, which is a request to move personal data or go without it, or after missing its response deadline. The organization concerned need not sit under your parent organization. The Claude Compliance API's beta, Claude Enterprise-only `user_preferences` endpoint calls these withheld instructions.